**A signature error before any message was generated**

An application measures the size of a Claude Sonnet 5.6 conversation, trims an old message, and measures again with the later thinking blocks still present. The second measurement can fail with a 400 stating "The block is bound to a different conversation", even though no reply was requested. Trimming counts as editing history, and the error from the history-editing check isn't limited to message creation. The Claude API endpoint that returned it here is `count_tokens`.